Each row of Claude Tag's **Auto-join channels** table is a single Slack channel name pattern, added with **Add pattern**. A row can also carry bundles, which belong to the Claude organization and attach in every matching channel Claude is in. A row without bundles is marked **Auto-join only**. Claude joins matching channels whether or not the row carries bundles. Editing a row's pattern or its bundles needs an Owner of the Claude organization.